# Handover note for the new owner of our MCP connector integration

You are inheriting the code that sends `mcp_servers` to the Claude Messages API. That parameter belongs to the MCP connector, a beta feature that calls tools on remote Model Context Protocol (MCP) servers with no MCP client on our side. Four things are worth knowing in your first week.

**One service still needs migrating.** It sends the deprecated beta header `mcp-client-2025-04-04`. The migration changes the header to `mcp-client-2025-11-20` and moves tool configuration out of the server definition into an MCPToolset object in the `tools` array:

```json
{
  "mcp_servers": [
    {"type": "url", "url": "https://mcp.example.com/sse", "name": "example-mcp"}
  ],
  "tools": [
    {
      "type": "mcp_toolset",
      "mcp_server_name": "example-mcp",
      "default_config": {"enabled": false},
      "configs": {"tool1": {"enabled": true}}
    }
  ]
}
```

That toolset is an allowlist. The same pattern also supports denylists and per-tool configuration.

**Bulk work can go through batches.** Message Batches API requests accept `mcp_servers`. An MCP tool call made there is priced like one in a regular Messages API request.

**An admin setting can stop the connector.** If **Allow access to the MCP connector** is turned off for the organization, direct requests with `mcp_servers` fail with `organization_mcp_servers_disabled`, and every batch request with `mcp_servers` comes back `errored`. The fallback is to run our own MCP client with the Anthropic SDK's client-side MCP helpers.

**Retention follows the standard policy.** Zero data retention (ZDR) arrangements do not extend to the MCP connector. Whatever is exchanged with MCP servers, tool definitions and execution results included, is kept under Anthropic's standard data retention policy.